A contractor working on a parking-payments app develops in WSL on a Windows laptop and has no sudo rights in the client's shared Linux box. He wants the same release of Anthropic's shell client for the Claude API in both places.

The install script for the Anthropic CLI (`ant`) covers Linux, WSL and macOS and needs no sudo:

```sh
curl -fsSL https://platform.claude.com/install/ant.sh | sh
```

This installs the latest release, and running the same command again later upgrades it. Since he wants matching versions, he ends the command with `sh -s X.Y.Z`, replacing `X.Y.Z` with the version number to pin:

```sh
curl -fsSL https://platform.claude.com/install/ant.sh | sh -s X.Y.Z
```

With the same number used on the laptop and the shared box, both machines get that specific release instead of whichever is newest on install day.